Any decision by a Maintainer or by the Core Maintainers of the Model Context Protocol (MCP) project can be vetoed from the top of the hierarchy. The people with that final say also choose and remove Core Maintainers, administer all project infrastructure, and sit within the Core Maintainer group themselves. They are expected to explain their reasoning in public. MCP names them Lead Maintainers, or BDFL, meaning Benevolent Dictator for Life.